# Memo template: preparing a wave of users for Claude Desktop on 3P

**Subject: Your move from claude.ai to Claude Desktop**

Our organization is moving from Claude Enterprise to Claude Desktop on 3P, the desktop app connected to our own inference provider. After the cutoff date, your last day of access to work in claude.ai, you won't have claude.ai or the Claude mobile apps.

**What you'll have.** Chat, Cowork, and Code remain, along with projects, artifacts, memory, scheduled tasks, file upload, skills, plugins, and connectors. Voice mode, Claude Security, and Claude Tag aren't offered, and Claude in Chrome depends on the Enterprise Admin Console. Memory is kept on your computer. Chat lacks chat-history search and nightly summaries, so Claude won't search your earlier chats there.

**Collect these from claude.ai first:**

- The originals of everything you uploaded to projects and chats, which the import leaves behind
- Word, Excel, PowerPoint, and PDF files that Claude created
- Exports of artifacts you need in another format
- A local file with your memory and your Instructions for Claude (named Instructions in the newer Settings layout)
- Skills you built, downloaded from Customize > Skills
- A list of your connectors, so you can request missing ones

**Finish these after your import:**

- Open every imported project, review its instructions, and accept them.
- Put your files back. A project's folder must be added to the project again before you can use it in Chat.
- Paste in the memory and instructions you saved.
- Reconnect your connectors.
- Repeat the import on the cutoff date. It picks up newer chats and creates no duplicates.